**Making every lease summary look alike**

*My summaries come back in a different shape each time, often with a chatty intro, and silent about clauses the lease lacks. Is there a template that addresses this?*

The sublease prompt in Anthropic's legal summarization guide, written for Claude Opus 5.6, targets all three problems. It lists the details to extract, asks for bullet points nested within an XML header per section, and places the document last:

```text
Summarize the following sublease agreement. Focus on these key aspects:

{details_to_extract_str}

Provide the summary in bullet points nested within the XML header for each section. For example:

<parties involved>
- Sublessor: [Name]
// Add more details as needed
</parties involved>

If any information is not explicitly stated in the document, note it as "Not specified". Do not preamble.

Sublease agreement text:
{text}
```

"Not specified" marks gaps, and "Do not preamble" asks for no intro.